`VideoRenderDataType` is the Zoom Windows Meeting SDK type that describes the kind of data a video render element carries in Custom UI mode. The partner-built Zoom plugin's guide lists three values for it: `VideoRenderData_Video`, `VideoRenderData_Avatar` and `VideoRenderData_ScreenName`. An app receives one of these values through the `onRenderDataTypeChanged` callback, which fires when a video element's data type changes.

```cpp
void onRenderDataTypeChanged(IVideoRenderElement* pElement, VideoRenderDataType dataType) override;
```